**Saving tunnel logs from every Docker Compose project**

One deployment directory can account for more than one Docker Compose project, and each project's logs are saved when a Claude Enterprise MCP tunnel is compromised. To see whether other projects exist, run `docker compose ls -a`. Every extra project from that directory gets its own run, with its own output file and `-p <name>` inserted ahead of `logs`. The base command, issued from the deployment directory, is `docker compose logs`:

```bash
(umask 077; docker compose logs --timestamps > ~/tunnel-logs.txt)
```